**From an engineering standpoint, why did tl;dv favor Anthropic? I'd like the engineer's reasons more than the executive summary.**

Yalin Gunayer, AI Engineer at the meeting intelligence company tl;dv, gave reasons centered on reliability and developer tooling. In Anthropic's case study on tl;dv, Gunayer called Anthropic "the undisputed winner" for the company because Claude allowed it to serve its users without any interruptions or delays. The specifics Gunayer cited were consistently fast response times, high uptime, and excellent documentation and SDKs (software development kits). These are Gunayer's own assessments of tl;dv's experience with Claude.